A payback period of under 3 months on an AI investment, 70 analyst hours saved every week through AI-assisted analytics and query handling, and a 100% productivity gain in certain cases are among the outcomes Anthropic reports for one financial services customer. The same list includes triple-digit speed-to-market improvements and a significant cut in outsourcing costs. These figures come from Anthropic's case study of IG Group and its use of Claude.